**Q: I assumed `/matter-intake` starts from a blank slate and knows nothing about my team's risk thresholds until I type them in. Is that right?**

No. The `/matter-intake` skill in the litigation-legal plugin of claude-for-legal begins by loading your practice profile, the file at `~/.claude/plugins/config/claude-for-legal/litigation-legal/CLAUDE.md`. From it the skill takes risk calibration (triage thresholds, materiality and the settlement ladder), the landscape (the conflicts method and the outside counsel bench) and the stakeholders to loop in. It reads a second file as well: `matters/_log.yaml`, the portfolio log in the same `litigation-legal` directory. The purpose of that read is to confirm that the new matter's slug, the short identifier generated from the matter name, is unique.